`/design-sync [hint]` is a Claude Code skill that publishes your repo's React design system to claude.ai as a Design System artifact. The optional hint names the design system. Publishing an artifact requires Claude Code v2.1.329 or later and a session that meets the requirements; otherwise, the sync stops. The command is unavailable on third-party providers and through a Claude apps gateway.

```
/design-sync Acme DS
```